`user.define_outcome` is preferred to `user.message` as the first event of a Claude Managed Agents session whenever the result is one deliverable that can be checked. An artifact, a report and a PR all qualify. The event carries a rubric, meaning a set of grading criteria, and the harness scores each iteration against it while the agent revises until the work passes. The two events are mutually exclusive as a kickoff: send `user.define_outcome` or send `user.message`, and never send both.